**Q: I'm writing the risk section of a design doc for Linked billing. Can I assume the OAuth endpoints and parameters stay fixed once we integrate?**

Don't assume that. Linked billing apps, which let customers pay for Claude usage through their own Claude organizations, are built on Claude Platform OAuth, and Claude Platform OAuth is a Beta Service. It is prerelease software whose endpoints, parameters, and behavior can all change during the beta. Anthropic also warns that it might not be suitable for production use.

Your doc can name the contractual basis too. The service is provided under your agreement with Anthropic, such as the Commercial Terms of Service, and under the Service Specific Terms.